Yusuf connected several outside tools to Claude Code on his laptop. His teammates have none of them, and one of his own connections seems misconfigured.

The claude-automation-recommender skill from the claude-code-setup plugin gives setup tips for these connections, called MCP servers (external tool integrations such as databases, APIs, browsers and docs). For team sharing, it says to check `.mcp.json` into the repo so the entire team gets the same MCP servers. For debugging, it says to use the `--mcp-debug` flag to identify configuration issues.

It also lists two prerequisites to recommend. The GitHub CLI, `gh`, enables native GitHub operations. The Puppeteer/Playwright CLI is for browser MCP servers. Yusuf would commit `.mcp.json` for his teammates, use `--mcp-debug` to track down the faulty connection, and have the relevant CLI in place if he works with GitHub or a browser server.